Priya runs internal tooling at a logistics company, and every month she sends a survey asking colleagues which Claude skills they actually use. Half of them never answer. Her organization is on a Claude Enterprise plan, so she can read the numbers directly from the Get Skill Usage endpoint, part of the beta organization analytics in the Claude API. It returns usage metrics for each skill in the organization, sorted by skill name.

```
GET /v1/organizations/analytics/skills?date=2026-03-10
```

Two conditions apply: the endpoint is available to organizations on a Claude Enterprise plan, and the API key must have the `read:analytics` scope. Results use cursor-based pagination, so when the list is longer than one page, Priya passes the `next_page` value from a response as the `page` parameter of her next request.